**The `items.sources` attribute**

`sources` is a read-only attribute on each item of the `anthropic_beta_claude_tag_slack_workspaces` data source in the Anthropic Terraform provider (public beta). For every setting, it names the settings level, such as a workspace or a channel, that the value in `settings` comes from. It has six members: `enabled`, `environment_id`, `guest_policy`, `instructions`, `model` and `reply_mode`. Each shares its name with a member of `items.settings`.

```hcl
data "anthropic_beta_claude_tag_slack_workspaces" "all" {
  include_inherited = true
}

output "sources" {
  value = data.anthropic_beta_claude_tag_slack_workspaces.all.items[*].sources
}
```